**My upgrade grep returned 300 hits. Edit them all?**

*Moving to `anthropic` Python SDK 1.x from 0.x. Results include tests, the README, even `site-packages`.*

Classify each hit first, then edit by category:

- **SDK call site:** edit.
- **Test:** edit, and keep the test meaningful.
- **Docs, README snippet or notebook inside the upgrade's scope:** edit.
- **Unrelated use of the same name:** leave alone. Examples are `urllib.parse`, a pydantic `.parse_obj`, a `temperature` variable that never reaches the SDK, and `httpx` calls to other services.

Installed packages and vendored third-party code are never modified. The `site-packages` results mean your search needs tighter exclusions, so re-run it without virtualenvs, `.git`, build output and vendored directories. The classified list that remains is your checklist.